An engineering manager has just been given a chat connection to the company's hiring system and sits at an empty prompt, unsure what he can reasonably type.

The marketplace listing for the Teamtailor plugin for Claude offers five typical requests that show the range:

- "Which jobs are actively hiring right now?"
- "Show the hiring pipeline for the Backend Engineer role"
- "Summarize the candidates in the interview stage"
- "Who applied this week?"
- "Move Anna to the next stage and tag her as top-candidate"

The first four read information from Teamtailor: active jobs, one role's pipeline (the stages candidates pass through), a group of candidates at one stage, and recent applicants. The fifth changes data, combining a stage move with a tag. He can substitute his own role title or candidate name and use the same phrasing.